**My Ruby web app serves lots of users. I assumed the SDK copies whatever I hand to a message thread, so can I share the same hashes and arrays between everyone?**

That assumption is wrong. A message thread in the Anthropic Ruby SDK (a beta feature, created with `client.beta.messages.thread`, that keeps a conversation on the server) does not copy the objects you pass to it. If you edit one of those objects afterwards, the edit can reach later requests. That includes automatic resumes, the follow-up requests that continue a turn that stopped early.

A change made for one user could therefore turn up in a request made for another user who shares the object. Give every user their own thread and their own objects.